**Our nightly batch job authenticates with a service account key in our Claude Console organization. Which filter shows everything that key ran?**

Use `api_key_ids[]`. In the beta Usage and Cost Analytics API, it matches every request that the key authenticated, no matter who the request is attributed to:

```text
api_key_ids[]=apikey_01Rj2N8SVvo6BePZj99NhmiT
```

The `actor_ids[]=apikey_...` filter is narrower: it matches only requests attributed to the key itself. The `actor` is the identity a request is attributed to, and a service account key acts as its linked service account, so that account is the actor on your job's requests. Personal keys work the same way with their linked user. A legacy workspace key differs because it has no linked identity, which makes the key its own `actor`.